**Briefing for plant managers: what a Claude for Manufacturing report should tell you about its data**

Claude for Manufacturing is a plugin of skills for plant work, published in Anthropic's `anthropics/claude-plugins-official` repository as a reference implementation that is not actively maintained. All of its skills share one guidance file, `shared/absent-is-not-zero.md`, whose title is "Absent is not zero, and stale is not current." By its own account, that file deals with the single most common way a manufacturing skill arrives at a confident wrong answer. It sets expectations for what you should see in a report.

**At the top.** If last night's scheduled export did not arrive, the report is meant to say so first, and a safety implication is the only thing allowed above that notice. The skill is told never to substitute yesterday's file silently. The stated reason is that people believe and act on a production report built on stale data, so such a report is worse than none.

**In the opening lines.** Expect the timestamp of each data source and the window of time it covers. The guidance regards a weeks-old export that nobody noticed as the normal failure. Where a system that could have been connected live was read from a file, the report should name it as export-sourced.

**In the body.** An empty part of a report looks like good news. A reader who sees no "open maintenance work orders" line will conclude "no open maintenance," when the truth may be "we could not see it." The skill must say which applies every time. Zero and absent are different facts that most systems conflate, and the guidance considers a field the customer never filled in far more common than a part that truly had zero production.